Marguerite runs the engineering side of a small furniture shop's online store. She wants Claude Code to follow her team's way of writing product pages whenever that work comes up, without anyone having to type a special instruction each time. The example-skill template in Anthropic's claude-plugins-official repository describes the kind of extension that fits: a skill.

According to the template, skills are "model-invoked capabilities that Claude autonomously uses based on task context." It contrasts them with two other kinds of extension. Commands are user-invoked, meaning a person triggers them. Agents are spawned by Claude. A skill instead provides contextual guidance that Claude incorporates into its responses. Since Marguerite wants the guidance picked up from the task itself, she would write her product-page rules as a model-invoked skill.